**First week with Claude Managed Agents. I see two domain fields on the web tools and can't tell them apart. Do I fill in both?**

Fill in one. They express opposite policies:

- `allowed_domains` is an allowlist. The tool can reach the hosts you name and no others.
- `blocked_domains` is a denylist. The tool never reaches the hosts you name.

The field goes on the `web_search` or `web_fetch` entry in the `configs` array of the agent toolset. An entry accepts either list but not both, and a list can hold up to 64 domains. Here is an allowlist entry:

```python
{"name": "web_search", "allowed_domains": ["docs.example.com", "arxiv.org"]}
```

Choose the allowlist when you can name every acceptable site, and the denylist when you only know which hosts to exclude.